`pincode_updated` is the customer SDK event that supplies the PIN agents should use in a Zoom Cobrowse SDK session. The cobrowse guide in the Zoom plugin for Claude calls this its "Critical PIN Rule." It warns against showing or relying on provisional PIN values that come from backend or session placeholders. The user interface should display one explicit value, for example labeled **Support PIN**, and only that value should be passed to the agent flow.